**Household reviews, rates and invitations in Claude**

Household reviews, opportunity analysis, meeting prep and follow-up can draw on portfolio reporting and Redtail CRM insights, which Orion's connector brings into Claude. Checking rates, managing invitations, working with client information and preparing for client meetings are possible once Claude is linked to an advisor's book of business through Flourish. Both are new connectors in Anthropic's Claude for Financial Advisors.